**Two things before I publish: a colleague sent me her QuickDesign design ids, and some of my own designs are videos. Will either trip up the Meta publish?**

Your colleague's ids will. Design ids passed to `quickdesign meta publish` must belong to the user who is logged in, and ids owned by anyone else are rejected with a 403. You can see the designs in your own library with `quickdesign design list`. The videos need no extra work from you. Video designs do require a thumbnail, but the QuickDesign backend resolves it automatically from the design row.